# Help desk questions answered from the Compliance API activity feed

Members of an organization sometimes ask about things that an administrator can verify through `GET /v1/compliance/activities`.

**"My personal account was supposed to move into the organization. Why did nothing happen?"**
A domain claim covers personal accounts on verified domains and has a deadline. Look for `domain_claim_cancelled`, which records that a pending claim was cancelled before it took effect. In that case the accounts on the claimed domains will no longer be migrated or deactivated at the deadline. The record's `domain_claim_id`, for example `"dclm_01Ab..."`, shows which claim it concerns.

**"The migration date I was told is different now. Who changed it?"**
Look for `domain_claim_deadline_updated`. It is recorded when Anthropic staff or an automated process moves a pending claim's migration deadline, to an earlier date or to a later one.

**"My request was blocked. Where does the text at the end of the error come from?"**
Inference hooks let the organization's own endpoint return a verdict that can block a request. The `inference_hooks_config_updated` activity holds two relevant fields. `deny_message_enabled` says whether a message is appended to the error, and `deny_message` holds the text that an administrator wrote. If the flag is on and `deny_message` is null, users see the built-in default message.

**"A block error had no extra explanation. Is that a fault?"**
Two configurations produce that result. `deny_message_enabled` may be off, in which case no text is appended regardless of the message. Or the administrator may have saved an empty message, recorded as an empty string in `deny_message`, which appends nothing even when the flag is on. An empty string and null are therefore different states, since null selects the built-in default.